At a restaurant group, a purchasing agent built on Claude Managed Agents asks the head chef to approve each large seafood order. The chef's instruction to the developer is firm: while she is deciding, the agent must not revise menus, message suppliers or do anything else.

For this design, leave async tools off. Async tools let an agent keep working while tool calls are open, and with them on, a pending approval holds only its own call. The seafood order would wait, but the agent would carry on with the menus. Without them, the agent does nothing else until its tool calls have results, which is the full stop the chef wants.

Omitting `async_tools` gives the session `{"type": "disabled"}`, as in this Python call:

```python
session = client.beta.sessions.create(
    agent=AGENT_ID,
    environment_id=ENVIRONMENT_ID,
)
```

No session update changes the setting, so it has to be right at creation.